Before a meeting with his accountant, a food truck owner wants a single document showing which contractors need forms and what is still unresolved. The year-end example in the tax-season-organizer skill, part of Anthropic's Small Business plugin, ends with a sample 1099 prep list that shows such a document. Its header reads:

```
## 1099 prep list — 2024
Prepared January 10, 2025 · For review by your accountant · Not tax advice
```

Five parts follow. A summary gives counts, such as 5 candidates identified and 2 missing W-9s. A 1099-NEC candidates table has columns for payee, total paid, sources, W-9 status and notes. A missing W-9 action list names contractors who must supply the form before filing. A PayPal payment processor note explains the 1099-K overlap. A next-steps checklist for the accountant closes the list.